**Q: Where does Wordsmith's CEO think in-house legal is heading?**

Ross McNairn, CEO of the legal AI company Wordsmith, gave his prediction in Anthropic's Claude case study. He said in-house legal "is effectively going to become the tendrils that spread through the entire company and accelerate every single team." He asked readers to imagine a lawyer on demand, instantly available whenever needed, personalized perfectly and controlled for their company. In that situation, he said, "The role of legal could be 100x more impactful than they currently are." The 100x figure is McNairn's forecast and is not a measured result.